To learn about events without polling a service or keeping a connection held open, you can hand that service a URL a single time and let it call you. Each time the event fires, an HTTP POST arrives at that address carrying a small JSON description of what happened. This mechanism is a webhook, and it is the first concept explained in skill.md, the setup guide for the quickstart in anthropics/claude-quickstarts that connects Linear to Claude Managed Agents.